# How to prepare SSH hosts for Claude Desktop v18.35363.2

Claude Desktop's Code tab can run sessions on a remote machine over SSH. Version 18.35363.2, released on 2026-12-04, changed what those hosts need. Its notes also covered 18.35363.0, which many computers received first with the same Claude Code and SSH helper versions, so the steps below applied to both builds.

**1. Stage both components first.** The release bundled Claude Code 2.1.335, and SSH hosts needed that version together with a new SSH helper:

```
Claude Code: 2.1.335
SSH helper:  3754268ff2b79cd48061380c856bf0e0153061f7
```

Administrators who install these on their hosts themselves, or who serve them from their own mirror, had to add both before computers updated. Until they did, an updated computer might not start SSH sessions on the host, or might not reach them.

**2. Check any launcher.** In third-party deployments, where Claude Desktop runs with a third-party provider, the release changed the version check for an SSH host's `processWrapper` launcher. From then on, the launcher could start a later Claude Code release, within 30 patches, provided that it passes the environment and every argument on. A launcher that drops an argument or the environment doesn't meet that condition.

**3. Look at the host's settings from the app.** The `settings.json` page in Settings gained a list of saved SSH connections, which lets you view a host's Claude Code settings. Three situations exclude the list: third-party deployments, installs where `allowedWorkspaceFolders` is set, and places where a HIPAA restriction applies. Steps 2 and 3 therefore never apply to the same install, because the launcher change was noted for third-party deployments and the connection list is unavailable in them.